A home-brewing advice app calls Claude Fable 5.2 through a provider lacking server-side refusal fallbacks. Its Ruby developer changed how the client is built so that declined questions get retried on another model, then wondered whether the individual calls need editing too.

They do. SDK-side refusal retries in the Anthropic Ruby SDK, meant for providers without server-side support, come in two parts. First, the client is created with this argument, an array of model hashes holding that provider's ID for the fallback model:

```ruby
middleware: [Anthropic::BetaRefusalFallbackMiddleware.new([{model: provider_fallback_model_id}])]
```

Second, every `client.beta.messages` call receives a state object, created once per conversation:

```ruby
state = Anthropic::BetaFallbackState.new

client.beta.messages.create(
  model: provider_model_id,
  max_tokens: 16000,
  messages: history,
  request_options: {fallback_state: state}
)
```

The `fallbacks` parameter stays out of these requests, since it belongs to the server-side mechanism.